The Claude API, used alone, left agent building to the developer. Turning Claude into an agent meant writing your own loop: ask the model what to do, run the tool, feed the result back, and repeat. The developer was also responsible for building and deploying the agent scaffolding, which may need tuning as models evolve. Anthropic's Applied AI team says this approach makes sense for agents that require full customization. For agentic workloads that are more predictable and less complex, it says, optimizing harnesses as models and products evolved became tedious.